**Glossary of terms for testing an eval of a Claude app**

An eval for a Claude-powered application consists of input cases, a runner that sends each case through the app, and a grader that scores each output. A pilot is a first run, often on a handful of cases. The terms below come up between the pilot and the first paid full pass.

**Oracle.** The reference answers, or an input that has to pass. Sent through the runner and the grader together, an oracle should score about 100%.

**Null.** Empty output, or one constant answer given to every case. A null follows the same complete path as the oracle and should score about 0%. Calling the grader alone does not count for either test, because the runner is part of what is being checked.

**`status: error`.** The record for a case in which an API call failed. It is distinct from `grade: 0`, which is a score. Cause an API error deliberately before the full run and confirm that the row carries `status: error`.

**Noise floor.** The amount by which scores move through chance alone, as observed in the pilot. Write it next to the improvement you hope to detect, and do so before paying for a full run.

**Discriminating case.** A case that carries signal from one round of changes to the next. Pilot data ranks cases by score variance across repetitions, distance from the median and judge disagreement, where a judge is a model used as grader. A case that passes every time, or fails every time, says nothing between rounds.

**Cost levers.** The three responses to a projected cost that is too high: a cheaper judge model, more aggressive caching, or trimming to the top K discriminating cases.